A junior analyst at an investment fund is asked a pointed question before the morning meeting: how many traders are betting against one of the fund's holdings, and is the stock expensive to borrow? He works in Claude and needs a data provider that concentrates on this subject.

The ORTEX plugin for Claude is led by exactly this material, which its marketplace listing calls short interest. The listing names four measures under that heading: how heavily a stock is shorted, what it costs to borrow, days to cover and shares left to borrow. It adds a fifth item, the ORTEX short score.

The analyst's first question matches the measure of how heavily the stock is shorted, and his second matches the cost to borrow. All of these figures come from ORTEX's proprietary stock and financial data, which the plugin makes available inside Claude.